**Worked example: reading Claude Academy progress through the Claude API**

Suppose a team lead wants to know how far colleagues have come in their Claude Academy courses. The Claude API represents this information as Academy Enrollments, each of which shows the progress of one organization member in one Claude Academy course.

Consider a small, hypothetical organization with two members who are studying:

- Priya is taking two different Claude Academy courses.
- Tomás is taking a single course.

Because an Academy Enrollment covers only one course for one member, Priya's progress is described by two enrollments, one for each course. Tomás needs just one. Together the two members account for three Academy Enrollments, so counting enrollments gives a different number from counting people.

To retrieve them, the team lead uses the operation called List Academy Enrollments, which is a GET request to this path:

```
GET /v1/organizations/academy/enrollments
```

That call lists the Academy Enrollments of the organization's members. Someone who wants a picture of Priya's learning as a whole would read both of her enrollments together, since each shows her progress in only one of her two courses. For Tomás, a single enrollment shows his progress in the one course he is taking.